**Q: Are cache diagnostics still a beta thing in the PHP library? I'd also like to know when the thinking option with "tools" in its name showed up.**

Version 0.52.0 of the Anthropic PHP SDK (2026-09-28) covered both. It made cache diagnostics generally available through `diagnostics`, which it placed on `MessageCreateParams` (the parameters for creating a message) and on `Message` (the object you get back).

The thinking option you have in mind is `between_tools`, a thinking type added in the same release. A later version, 0.59.0 (2026-10-15), added `between_tools` to the thinking types listed in model capabilities. To use the thinking type or generally available cache diagnostics, install 0.52.0 or later.